A procurement specialist has an agent comparing suppliers across a long search. He would like it to jot down findings somewhere and look them up later, much as he does in a notebook, so they aren't lost when the job outgrows what the model can hold at once.

A memory folder provides that. Anthropic's April 2026 article on agent harness design describes it as allowing Claude to write context to files and later read them as needed. It is one of the simple ways Anthropic has given Claude to choose for itself what content to persist, since long-running agents can exceed a single context window.

Anthropic said it had seen Claude use a memory folder for agentic search and reported a result. On the BrowseComp-Plus benchmark, giving Sonnet 4.5 a memory folder lifted accuracy from 60.4% to 67.2%.